**A force-enabled plugin with a `command` source stays off**

An administrator may force-enable a Claude Code plugin in managed settings and still find it disabled in terminal sessions. If the plugin has a `command` source, the cause can be the managed key `allowManagedHooksOnly`, which at `true` switches off command-sourced plugins in the terminal whether or not they are force-enabled. The remedy is a second setting, written out with an explicit value: `"disableCommandPluginSources": false`. With that value in place, plugins with a `command` source are allowed alongside the hook restriction.